**After the prompt changes, do I rerun the whole model and effort grid?**

*I'm new to eval-driven cost tuning on the Claude API. If a better prompt can revive cheaper setups, it sounds like I have to start the comparison over.*

No, you test exactly one cell, meaning one pairing of model and effort. After the prompt climb, pick a cell one effort notch lower, or one model tier lower at the effort that just passed, and run it. Two outcomes are possible. If it passes your eval at a cost under the incumbent's (the configuration currently winning), it becomes the configuration that the final confirmation run tests. If it does not, the incumbent stands and goes to the confirmation instead. Neither outcome re-opens the search.